**Q: A teammate told me that if `./scripts/lint` passes in anthropic-sdk-ruby, I've run the same lint as CI. Is that true, and what are the other everyday commands?**

Your teammate is right: the repository's CLAUDE.md says `./scripts/lint` is exactly what CI runs, and it should be run before pushing. `./scripts/bootstrap` installs the bundle. `./scripts/test` starts the mock API server and then runs the suite; the mock is `./scripts/mock`, and it needs Node. One test file can be run on its own through rake, with the file's path in place of the ellipsis.

```sh
./scripts/bootstrap
./scripts/test
./scripts/lint
bundle exec rake test TEST=test/anthropic/…_test.rb
```